Several of a hospital-scheduling startup's cloud discount deals end soon. Its chief technology officer wants to sketch a few purchasing strategies, set them side by side, adjust one and put it into effect.

The Archera connector for Claude, listed in the Claude marketplace, lets a user build, compare, edit and apply commitment plans. These are plans for cloud commitments such as Reserved Instances, Savings Plans and Committed Use Discounts on AWS, Azure and Google Cloud. Archera's listing names four plan types: Recommended, Balanced, High Savings and Agent-Built. The connector can also model renewals and exchanges.

She could ask Claude in plain language to compare a Balanced plan with a High Savings plan, model renewals of the expiring commitments, edit the plan she prefers and then apply it. Archera says planning is among the features that are free forever.